The "auto" option in the unified Claude model picker is the model router, in beta for Enterprise plan organizations. If it's missing after the router has been enabled, confirm that Efficient mode is off, since members whose role has it on don't get Auto. Check also that users are testing with a "Custom" role under Organization settings > Members. Users should reload Claude after the router is enabled.